How far Claude should go beyond or stay within an assignment is a question with per-model prompting advice. For Claude Opus 5, Anthropic pairs task scope with over-verification. For Claude Sonnet 5.5, the topic is initiative and scope, and for Claude Sonnet 5.6 it is unrequested changes. Users of Claude Fable 5.2 or Claude Mythos 5.2 find approvals, code ownership and caution that builds up in "Prompting Claude Fable 5.2."